**Where punctuation may appear in an MCP metadata key name**

Hyphens, underscores and dots are allowed after the prefix of a `_meta` key in the Model Context Protocol (MCP) 2026-07-28, but only between other characters. The first and last characters MUST be alphanumeric, meaning they match `[a-z0-9A-Z]`; an empty value is exempt from that requirement. By this rule `trace_id.v2` is valid, while `_trace` and `trace.` are not. The part of the key that the rule governs is called the name segment, and it comes after the optional prefix, such as `com.example/`.

```text
com.example/trace_id.v2
```